**Someone on my team insists Files and Skills are the beta parts of the Claude API and the agent endpoints aren't. Is that accurate?**

It's the other way around. The Claude API's beta list has three entries: the Agents API, the Sessions API and the Environments API. These cover agent configurations for Claude Managed Agents, agent sessions and sandbox templates. Beta features are accessed with beta headers, so account for that when you build against them.

The Files API and the Skills API are not on the beta list. Neither are the Messages, Message Batches, Token Counting and Models APIs. If your team tracks beta dependencies, the paths to flag are `/v1/agents`, `/v1/sessions` and `/v1/environments`.